**The evaluation-first approach**

The evaluation-first approach is a systematic way to develop prompts for a Claude API application. The developer runs the prompt through an evaluation pipeline, which scores it, and receives objective metrics about its performance. Those metrics span a broader range of test cases than testing the prompt once or a few times would cover. The approach is data-driven, and it requires more upfront investment in time and testing infrastructure.